**Q: My manager wants a short readiness checklist for Security posture activities. Our pipeline takes in every Compliance API Activity Feed activity, so is the list just "done"?**

The list has two items. Your pipeline already receives Security posture activities (type `org_security_control_attestation_updated`) as long as no `activity_types[]` filter leaves them out, but two gaps can still lose data:

1. **Unrecognized values.** The code that handles each activity should pass through any `type` or field value it does not know.
2. **Late activities.** One of these activities can become queryable after the feed's usual 1-minute indexing lag, carrying a `created_at` that is already in the past. A pipeline that requests only newer activities misses it. Add a 4-hour look-back re-read on every run and a 15-day re-read once a day, deduplicating on `id`.